# Code Review: Frontmatter for a Spreadsheet Agent Skill

A teammate submitted this YAML frontmatter, the metadata block at the top of the `SKILL.md` file that defines an Agent Skill for Claude:

```yaml
---
name: claude-tools
description: I can help you process Excel files
---
```

**Comment 1, on `name`.** `claude-tools` contains the reserved word `claude`, so it cannot be used; `anthropic-helper` would fail for the same reason. Shortening it to `tools` swaps one problem for another, since `tools`, `helper` and `utils` are too vague, and `data`, `files` or `documents` are too generic. Consider the gerund form, a verb plus -ing, which names the activity directly: `analyzing-spreadsheets`. It also satisfies the rule that a name has only lowercase letters, numbers, and hyphens.

**Comment 2, on point of view.** The description speaks in first person. Descriptions are injected into the system prompt, and an inconsistent point of view there can cause discovery problems, so always write in third person. Rewording to "You can use this to process Excel files" is no better. "Processes Excel files and generates reports" shows the right voice.

**Comment 3, on content.** The `description` is what makes it possible for Claude to discover the Skill. It needs specific key terms and must cover two things: what the Skill does, and the triggers or contexts in which to use it. The submitted line names no trigger.

**Suggested revision:**

```yaml
---
name: analyzing-spreadsheets
description: Analyze Excel spreadsheets, create pivot tables, generate charts. Use when analyzing Excel files, spreadsheets, tabular data, or .xlsx files.
---
```

The first sentence lists capabilities, and the second supplies concrete terms, including the `.xlsx` extension, that mark when the Skill applies.